**I just want to export exactly what's on my screen in Claude for Government tenant analytics, but the "This table" option has disappeared from the download menu. Why?**

Check how the table is laid out. On the **Analytics** page (beta) in the tenant admin portal, the **Download CSV** menu leaves out **This table** when the loaded table has one row per organization. In that case, download **By organization**, which has the rows.

Check the dates as well, because **This table** is for ranges of up to 31 days. When the file is available, it exports the table that you loaded, up to 50,000 rows.